**Telling a compaction what to keep in a Go tool run**

When a tool run in the Anthropic Go SDK has gathered page URLs and its history is about to be replaced by a summary, you can ask for those URLs to be kept. The request goes in the `Instructions` field of `anthropic.BetaSummarizeCompactionParam`. An empty config is valid too and stands for `{"type": "summarize"}`. Either form matches the `Compaction` field of `BetaMessageNewParams` and is passed to `CompactBeforeNextTurn()`, with beta `compact-2026-09-04` in `Betas`.

```go
cfg := anthropic.BetaCompactionConfigUnionParam{
	OfSummarize: &anthropic.BetaSummarizeCompactionParam{
		Instructions: anthropic.String("Keep the page URLs found so far."),
	},
}
runner.CompactBeforeNextTurn(cfg)
```